# The iMessage plugin's access.json: an overview

The iMessage channel plugin for Claude Code, published in the `anthropics/claude-plugins-official` repository, connects the assistant to Messages on macOS by reading the Messages database `~/Library/Messages/chat.db` directly. Every text that arrives on the Mac reaches a gate, and one file decides which conversations get past it: `~/.claude/channels/imessage/access.json`.

The file has six top-level keys:

| Key | What it governs |
| --- | --- |
| `dmPolicy` | Handling of texts from senders not in `allowFrom` |
| `allowFrom` | Handle addresses that may reach the assistant |
| `groups` | Group chats the assistant takes part in |
| `mentionPatterns` | Regexes that count as a mention |
| `textChunkLimit` | Threshold for splitting outgoing text |
| `chunkMode` | Strategy for splitting |

The file does not have to exist. When it is missing, the plugin acts as though the policy were `allowlist` and every list were empty, which leaves self-chat (texting yourself) as the only traffic that passes.

That fallback agrees with the default of `dmPolicy`, which is `"allowlist"`. The reason for the default is that the plugin reads the user's personal `chat.db`. The other values are `pairing` and `disabled`, and self-chat bypasses the policy whichever value is set.

The last two keys concern outgoing replies. `textChunkLimit` is the point at which text is split, with a default of 10000. iMessage imposes no length cap, so the split exists for readability. `chunkMode` takes `length`, which cuts at the limit, or `newline`, which prefers paragraph boundaries.